**How long to keep the old Agent Proxy during a replacement**

The signal for retiring an old proxy is a runner's session that has worked through its replacement. Until then, the old one stays up with its account, its files, and its key intact, unless there is reason to think it may be exposed. This handover applies in Claude Code deployments where the self-hosted Agent Proxy doesn't qualify for an in-place update, and so a new proxy has been set up on its own separate machine.